**`/summarize-changes`: testing an example skill in Claude Code**

`summarize-changes` is an example Claude Code skill that you create to summarize uncommitted git changes and flag risks. To test it, open a git project, make a small edit to any file, and start Claude Code by running `claude`. Then invoke the skill directly by name:

```text
/summarize-changes
```

Alternatively, let Claude invoke it automatically by asking something that matches its description:

```text
What did I change?
```

Either way, expect a short summary of the edit and a list of risks.